**Q: How can I test that Anthropic can actually get my issuer's signing keys? I suspect that's what is breaking Workload Identity Federation for our Claude API workloads.**

The test depends on the issuer's `jwks.type`, which sets how Anthropic obtains the JWKS (the public keys that verify JWT signatures).

- In `discovery` mode, fetch `<jwks.discovery_base or issuer_url>/.well-known/openid-configuration` over public HTTPS on port 443 and confirm that the `jwks_uri` it lists resolves.
- In `explicit_url` mode, fetch the JWKS URL directly.
- In `inline` mode, Anthropic fetches nothing, so confirm that the issuer's signing key has not rotated since you registered the keys.

An issuer that rotated its key and began signing immediately can also see failures for up to a minute while Anthropic's JWKS cache refreshes.